A karaoke-app developer drafted one catch-all template for registering identity servers with Claude Platform. It holds a metadata address, a key address and pasted keys all together, on the theory that extra fields are harmless.

Workload Identity Federation, which swaps an identity provider's JWT for a short-lived Claude API token, does not shape the issuer's `jwks` object that way. The `type` selects how Anthropic obtains the public keys (the JWKS), each type has its own companion field, and those fields are mutually exclusive:

```json
{ "type": "discovery", "discovery_base": "https://..." }
{ "type": "explicit_url", "url": "https://..." }
{ "type": "inline", "keys": [...] }
```

The template should become three. `discovery_base` is optional and is set when the discovery URL differs from `issuer_url`. An issuer serving TLS from a private certificate authority can add the optional `ca_cert_pem` string, which `discovery` and `explicit_url` both accept.